# Questions about following up on a code review in Claude Code

These questions cover the work that comes after `/code-review`, Claude Code's clean-context reviewer, has reported its findings.

**How should a fix be requested?**

Ask for evidence together with the fix. For a finding about a skipped test, the request could read:

```
Fix the first finding: don't skip the empty-email test and restore the original assertion. Then run the tests and show me the output.
```

**Does a fix need its own review?**

It does when it eventually grows into a large change of its own. In that case, run `/code-review` again.

**If the fix is rolled back with `/rewind`, which files are restored?**

The answer depends on how each file was changed. `/rewind` lets you pick the prompt that produced a change and restore the code and conversation. Consider two files:

- The first was changed only by a shell command Claude ran, such as a package install. It is not rolled back.
- The second was edited by Claude with its file editing tools in the conversation, and a shell command changed it afterward. Rolling back undoes that later shell-made change to the file as well.

**What if the reviewer keeps reporting the same issue?**

After the same issue has been flagged a few times, it can be worth turning it into a written rule. The place for that rule is CLAUDE.md, which Claude reads at the start of every session.